Lena manages marketing for a travel site and compares this week's search report with last week's. The latest day looks unusually low, and she suspects its numbers aren't finished. She also wants a developer to schedule pulls that fetch only new data.

Both needs fall under gsc-api-freshness-windows, a skill in the GSC (Search Console) Optimizer - Automations.app plugin listed in the Claude marketplace. The listing says it designs date windows and freshness metadata for three kinds of Search Console API results: final, recent and hourly. It names three occasions for use: comparing reports, detecting incomplete days and scheduling authorized incremental retrieval. Lena's week-over-week check and her suspicious last day match the first two, and the developer's schedule matches the third, provided that retrieval is authorized. They add the plugin to Claude and use this skill to design the date windows and freshness metadata.